A graduate student in pharmacology is writing a thesis chapter and wants one place to look up what the U.S. drug regulator has said about a compound and what the published papers say, without paying for a subscription database. She also needs every claim traceable, because her advisor checks references.

One option in the Claude marketplace fits this need: Arca FDA, Trials & PubMed, listed at claude.com/marketplace/plugins/arca-life-sciences. Its listing describes it as free biomedical research and regulatory intelligence covering FDA guidance, warning letters, drug labels, device approvals and scientific literature. Results come with citations to the original sources, so she can follow each one back to the record behind it. She adds the plugin with the "Add to Claude" link on that page. The listing notes that what it returns is research material, not medical advice.